To look up the newest version of a plugin in a Claude Enterprise organization without knowing that version's ID, pass the literal `latest` in place of the ID. The Plugins API resolves it at request time to the version named by the plugin's `latest_version_id`. A specific `pluginver_` ID works in the same position. The lookup needs an Enterprise Admin API key carrying `read:plugins`, and it maps to `GET /v1/organizations/plugins/{plugin_id}/versions/{version}`. In the Python SDK the method is `versions.retrieve`, with the version as the first argument:

```python
client = anthropic.Anthropic()

version = client.organization.plugins.versions.retrieve(
    "latest", plugin_id="plugin_01Hq3vX8kZcN2mB7pR4tY9wL"
)
print(version.id)
```